Two separate components govern how long a container lives in the claude-quickstarts Cloudflare Containers demo. Deciding when the session has been idle long enough falls to the `ant` CLI, which applies `--max-idle 60s` after `session.status_idle` with `stop_reason: end_turn` and restarts the clock on any other event. Preventing Cloudflare from reclaiming the VM while `ant beta:worker run` is alive requires renewing `sleepAfter`, done by streaming the session's status. That second duty, and the container's lifetime, belong to the per-session Durable Object `SandboxContainer` in `src/container.ts`.